A graduate student, Ines, notices that her Claude Code plugin's script repeats nearly the same extraction line for every setting, and she would rather read them all together. The parsing reference in the plugin-settings skill of Anthropic's plugin-dev toolkit has a pattern that parses multiple fields in one pass. It assumes `$FRONTMATTER` already holds the YAML lines between the `---` markers of `.claude/plugin-name.local.md`.

```bash
while IFS=': ' read -r key value; do
  value=$(echo "$value" | sed 's/^"\(.*\)"$/\1/')

  case "$key" in
    enabled)
      ENABLED="$value"
      ;;
    mode)
      MODE="$value"
      ;;
    max_size)
      MAX_SIZE="$value"
      ;;
  esac
done <<< "$FRONTMATTER"
```

The loop splits each line into a key and a value, the `sed` step removes surrounding double quotes if present, and the `case "$key"` statement assigns the value to the matching variable. Ines gets `ENABLED`, `MODE` and `MAX_SIZE` from a single loop.